`permission_policy` appears at two different depths in the `tools` array of a Claude Managed Agents (beta) agent. A custom tool (`type: "custom"`) takes it as a top-level field of its own entry. The built-in toolset, `agent_toolset_20260401`, nests it in `default_config`. With `auto`, a call can pause for approval. Both placements in TypeScript:

```typescript
tools: [
  {
    type: "agent_toolset_20260401",
    default_config: { enabled: true, permission_policy: { type: "auto" } },
  },
  {
    type: "custom",
    name: "run_tests",
    description: "Run the test suite",
    input_schema: {
      type: "object",
      properties: {
        test_path: { type: "string", description: "Path to test file" },
      },
      required: ["test_path"],
    },
    permission_policy: { type: "auto" },
  },
],
```